Greta administers systems for a furniture manufacturer that uses Claude through Microsoft Foundry. She is adapting a snippet that looks up a stored product manual's name and size. The snippet sends `Authorization: Bearer` to `api.anthropic.com`, which doesn't match her Foundry resource or key.

On Microsoft Foundry, the Files API's Get File Metadata request goes to the resource's own hostname and authenticates with an `api-key` header:

```bash
curl https://$ANTHROPIC_FOUNDRY_RESOURCE.services.ai.azure.com/anthropic/v1/files/$FILE_ID \
    -H 'anthropic-version: 2026-10-21' \
    -H "api-key: $ANTHROPIC_FOUNDRY_API_KEY"
```

Greta changes three things. Her resource name, held in `ANTHROPIC_FOUNDRY_RESOURCE`, comes before `.services.ai.azure.com`. The path gains an `/anthropic` prefix ahead of `/v1/files/$FILE_ID`. Her Foundry key, held in `ANTHROPIC_FOUNDRY_API_KEY`, is sent as the value of `api-key`, with no "Bearer" in front. The `anthropic-version: 2026-10-21` header stays the same, and the call returns the manual's `FileMetadata` object.